**Rollout briefing: pushing hooks and environment variables through the Claude apps gateway**

Before you add `hooks` or `env` to a managed policy in `gateway.yaml`, know that both take effect on developers' machines and can prompt them.

**Where they run.** Entries in `env` are merged into the Claude Code CLI process and serve purposes such as telemetry, auto-update control, and model-name overrides. For updates there are two variables. `DISABLE_AUTOUPDATER` stops background updates, and `DISABLE_UPDATES: "1"` blocks manual updates as well, for teams that pin versions through their own distribution. Org-wide hook commands also execute locally, never on the gateway:

```yaml
hooks:
  PostToolUse:
    - matcher: "Edit|Write"
      hooks:
        - { type: command, command: /usr/local/bin/audit-edit.sh }
```

Confirm that the command's path exists on each client OS in the policy.

**What triggers a prompt.** Policy settings travel over the network, so the CLI asks each developer for approval in a security dialog before applying settings such as these:

* `hooks`
* `env` variables that need approval, including proxy and base-URL variables and the `OTEL_EXPORTER_OTLP_ENDPOINT` value pushed by the gateway's telemetry settings
* shell-execution settings such as `apiKeyHelper` and `statusLine`
* the sandbox binary settings `sandbox.bwrapPath`, `sandbox.socatPath`, and `sandbox.ripgrep`
* sandbox settings that intercept traffic, inject credentials, or weaken isolation, such as `sandbox.network.tlsTerminate` and the proxy port settings

**What to tell developers.** A developer who declines sees Claude Code exit that session instead of applying the policy. A running interactive session shows the dialog on the next hourly poll, and otherwise it appears at the next interactive startup. Non-interactive runs such as `claude -p` can't display it, so they apply the settings for that run only without recording approval.